**Where the corporate-legal plugin keeps entity filing deadlines**

Filing deadlines for a company's legal entities need one place to live, with a standing reminder that those dates must be checked before anyone relies on them. In Anthropic's claude-for-legal corporate-legal plugin, that place is a YAML file whose header reads "Disclaimer: deadlines are reference only — confirm with registered agent or Secretary of State". The entity-compliance skill reads and writes it at this path:

```
~/.claude/plugins/config/claude-for-legal/corporate-legal/entities/compliance-tracker.yaml
```